Before Claude Enterprise users can put a cost code on a chat or session, an Owner has to turn the capability on, since the beta announced December 11, 2026 starts out disabled. The Owner opens a tag under Organization settings > Organization > Tags and changes one setting to Optional. That setting is named Chats and sessions.